An onboarding tool at a bank suggests training to employees based on which Claude products they have tried. Its logic assumes that a product block in a user's record means the product was used, so everyone appears to have tried everything.

The Claude Enterprise Analytics API includes per-product metric objects, such as the Office Agent or Cowork metrics on a user-activity record, on every record. An organization with no usage of a product receives zero counts and never a `null` object for it. The tool should test the counts instead of the object's presence.

One product behaves differently. Chat and Cowork unified brings Cowork's features into claude.ai chat, and on deployments that do not offer it, its fields are omitted from the response. The parser should treat `chat_cowork_unified_metrics` as optional and can rely on the other product objects being there.